`com.anthropic.models.beta.messages.MessageCreateParams` is the parameters class for beta message requests in the Anthropic Java SDK. It is what `client.beta().messages().create(...)` takes, and that call returns a `BetaMessage`. A second class shares the simple name, `com.anthropic.models.messages.MessageCreateParams`, and serves non-beta Claude API requests. Only the package tells them apart:

```java
// beta requests
import com.anthropic.models.beta.messages.BetaMessage;
import com.anthropic.models.beta.messages.MessageCreateParams;
```

```java
// non-beta requests
import com.anthropic.models.messages.MessageCreateParams;
```